**Where the TRES exchange flow can fail, in step order**

The tres-wallets-upload skill, from the TRES Finance plugin for Claude Code, connects exchange accounts to Tres Finance through steps EX-1 to EX-6, using GraphQL calls to the TRES MCP server. The recovery instructions below are arranged by the calls they concern.

**EX-1, listing exchanges.** Claude fetches the supported exchanges live and never hardcodes them:

```graphql
query GetAllValidatedExchanges {
  ledgerFilters {
    allValidatedExchanges {
      id
      displayName
    }
  }
}
```

If `allValidatedExchanges` comes back empty, the fallback is to inform the user and link to https://help.tres.finance.

**EX-2, fetching credential fields.** The `exchangeRequiredFields` query returns the credential fields for the chosen exchange. An empty result means that Claude should tell the user the exchange may need manual setup and link to the guide. The integration guide that the exchange flow shows is at https://help.tres.finance/article/integrating-your-exchange-accounts-with-tres-finance.

**EX-3 to EX-5, collection and review.** Claude gathers credentials in conversation, queues the accounts and waits for explicit confirmation.

**EX-6, creation.** Claude calls the `updateBatchInternalAccounts` mutation for the queued accounts. Afterwards it shows success or failure for each account, surfaces the `issueType` and `errorMessage` fields of every failure, and offers to retry the accounts that failed.

Two further recovery rules cover failed submissions. When the mutation returns an error, Claude shows the error per wallet and offers a retry. When the exchange credentials are rejected, Claude shows the validation error and prompts the user to enter the credentials again.